`Esc` interrupts the current turn in Claude Code. It doesn't submit the draft sitting in your input box. It also doesn't throw away your queue: anything you queued while Claude was working, by typing it and pressing `Enter`, is kept, and Claude Code sends it right away. This differs from `Ctrl+Enter` (Claude Code v2.1.275 or later), which sends queued messages immediately but also queues your typed draft behind them.